**We just hired a few new reps. Now that Claude has built our competitor battlecards, can I reuse that work for practice calls?**

Yes. Continue the conversation and Claude can turn the same competitive intelligence into realistic role-play scenarios for new sales team members. The scenarios draw on objections that actually appear in your loss data, so trainees rehearse what prospects have really said. A follow-up prompt like this does it:

```
Create three realistic sales call scenarios using actual objections from our BackupPro losses. Include the objection, our response, and likely follow-up questions.
```

Replace BackupPro with whichever competitor you want to train against. Each scenario then gives the new rep the objection, your team's response and the questions likely to come next.